`jwks_uri` is a setting of a self-hosted Claude Managed Agents server that changes where the public keys for agent tokens are found. Agent tokens are the short-lived JWTs that the server signs to name an agent in MCP calls. If the setting is present, the key set is at that URL. If it is absent, an MCP server or gateway fetches `<issuer>/.well-known/jwks.json`, where `<issuer>` is the issuer URL. Within the set, the receiver selects the key whose ID matches `kid` in the token's header and, for an RSA key, verifies with `RS256`.